Priya administers her company's Claude Enterprise organization. A colleague pasted a role ID into a ticket and asked what that role is called, and Priya wants to look up that one record from her terminal.

The Get RBAC Role endpoint of the Claude API does this job. It fetches a single RBAC Role, identified by its ID, through a GET request to `/v1/organizations/rbac_roles/{rbac_role_id}`. Priya swaps the placeholder for the ID from the ticket:

```bash
curl https://api.anthropic.com/v1/organizations/rbac_roles/$RBAC_ROLE_ID \
    -H 'anthropic-version: 2026-10-21' \
    -H "Authorization: Bearer $ANTHROPIC_API_KEY"
```

The endpoint belongs to the RBAC Roles API, which only Claude Enterprise organizations can use. Priya's organization is on Claude Enterprise, so it qualifies, and a successful call hands back the role as an `RBACRole` object.